**Is the gateway budget the only way to cap usage in Claude Desktop?**

*I always thought any per-person limit had to be enforced by our LLM gateway, and that Claude Desktop only displays what the gateway reports. Can the app limit anything itself?*

It can. Claude Desktop is able to limit each user's tokens, and that token limit is separate from whatever budget your gateway enforces. The app can also warn users before they reach it. You set it up with the token limit keys in the app's configuration; check where the limit applies when you configure those keys.

In Claude Desktop 20.24353.0 or later, the token count can also start over monthly for all users, through `inferenceTokenWindowPeriod` and `inferenceTokenWindowHours`, after devices are updated.